`ZoomAuth` is the Node.js class in the Zoom plugin's Authentication Guide that fetches and caches a Zoom Server-to-Server OAuth token using axios. Its `getAccessToken()` method returns the cached token only while more than 60 seconds remain before expiry, and otherwise requests a new one:

```javascript
if (this.token && this.tokenExpiry > Date.now() + 60000) {
  return this.token;
}
```

After a fresh request, the class stores the token and computes the expiry from `expires_in`, converting seconds to milliseconds:

```javascript
this.token = response.data.access_token;
this.tokenExpiry = Date.now() + (response.data.expires_in * 1000);
```